**Q: Which Zoom plugin skills for recordings and transcripts?**

The Recording & Transcription use case in the partner-built Zoom plugin, found in Anthropic's knowledge-work-plugins repository, lists three skills across two modes.

Pipeline mode, where an app archives or processes recordings through webhooks and the REST API, uses two of them. `zoom-webhooks` receives `recording.completed` events, and `zoom-rest-api` downloads the recordings and transcripts.

Agent mode, where an AI agent looks for meeting content, uses the third. `zoom-mcp` handles AI-driven retrieval of transcripts and summaries. A deterministic archival pipeline therefore leans on the first two skills, and agent retrieval leans on `zoom-mcp`.